Elin types on a compact Swedish keyboard, and one Claude Code shortcut forces her hand into an awkward stretch dozens of times a day. She has considered remapping keys across her whole operating system just to fix it.

A narrower fix exists inside Claude Code. The `/keybindings` command remaps any key:

```
/keybindings
```

The settings live-reload, so Elin's changes take effect as she makes them, and she can try one arrangement after another until her hand is comfortable. They are stored in `~/.claude/keybindings.json`, in the `.claude` folder of her home directory, which is where she looks when she wants to review what she has set. If she were after Vim keybindings instead, she would open `/config` → Editor mode.